Removing long-running operations and optimizing the script's performance are two of the suggested responses when a Claude Code hook times out. The third concerns configuration rather than code: reducing the timeout set in `hooks.json`. All three suggestions come from the plugin-dev hook-development scripts README in the anthropics/claude-plugins-official repository, where they are grouped under the heading "Hook times out".